**Decision guide: Claude Design, Claude Slides, and getting work out**

Claude Design creates on-brand designs, prototypes, and interactive microsites through conversation with Claude. Presentations belong to a different tool, Claude Slides. Match the request to the tool as follows.

| You want to… | Use |
|---|---|
| See a UI idea as something clickable | Claude Design: describe the UI and get a working interactive prototype or mockup |
| Publish-ready single page for a launch | Claude Design: build a microsite or landing page |
| Adjust a specific part of a design | Claude Design: annotate the canvas with inline comments and ask Claude to implement them |
| Turn notes, a report, or a past conversation into a deck | Claude Slides |
| Give engineers something to build from | Claude Design: export design intent for Claude Code or your existing development workflow |

**Choosing an output format.** Work made in Claude Design can leave as an HTML bundle, a PPTX file, a PDF, or Google Slides. It can also be handed off to Claude Code or sent to partner tools. Decks made in Claude Slides are on-brand and export to PowerPoint or PDF.

**An admin detail for Team and Enterprise organizations.** Claude Slides is controlled by its own setting, located in Organization settings > Artifacts. If a colleague needs to build presentations, that setting is the one to check.